**Q: What makes "instant" compaction instant? Summarizing a long Claude chat takes time.**

The summary is written before it is needed. Compaction means replacing a long conversation with a summary, called the session memory. In the Claude Cookbook's Python class `InstantCompactingChatSession` (Anthropic SDK, `claude-sonnet-4-6`), `chat()` checks two token-threshold helpers after every assistant reply and proactively starts a background update when either one passes:

```python
background_status = None
if self._should_init_memory() or self._should_update_memory():
    self._trigger_background_update()
    background_status = "initializing" if self.session_memory is None else "updating"
return assistant_message, response.usage, background_status
```

When the context later fills up, the pre-built memory is swapped in. The caller receives three values: the assistant message, the usage object, and a status that is `"initializing"`, `"updating"` or `None`.